**Question:** I'm new to contributing to Anthropic's C# SDK. When my streaming code meets a content block type it has never seen, should it throw so the problem is visible? That feels like the safe choice to me.

**Answer:** Throwing is the mistake here. Claude API responses can contain enum values, block types and fields that a given version of the SDK doesn't model. The contributor guide, CLAUDE.md in anthropics/anthropic-sdk-csharp, therefore asks you to enumerate the cases you handle and pass everything else through untouched.

Streaming and middleware code is where this matters most, because an exception thrown there tears down the caller's response.